**A 5xx that wasn't retried?**

*I understood the Anthropic TypeScript SDK to retry purely by status code, with a fixed pause. Yet one server error surfaced after a single attempt, and the gaps between other retries vary.*

Status is not the final word. If a response includes an `x-should-retry` header, whose value is `true` or `false`, the SDK obeys that header in place of the status code. A 5xx carrying `x-should-retry: false` isn't retried, so check the error's headers with `err.headers?.get("x-should-retry")`.

The pause isn't fixed either. Between attempts, the SDK waits for the time given in the `retry-after` header. Otherwise it uses a short exponential backoff, which also produces uneven gaps.